**The two places that send `user_custom_tool_result` (Managed Agents, Rust SDK)**

`user_custom_tool_result(&call.id, output)` returns a custom tool's `String` output to a Claude Managed Agents (beta) session. A Rust client sends it at two moments. One is right away, for an `AgentCustomToolUse` event whose `evaluated_permission` is `Allow`. The other is later, when a call approved under `Ask` comes back as a `UserToolConfirmation` event with `result` `Allow`. A call that already has a result is not run at either moment. You write `run_custom_tool` and `send`.

```rust
let run = |id: &str, name: &str, input: &serde_json::Value| {
    let output: String = run_custom_tool(name, input);
    send(BetaManagedAgentsEventParams::user_custom_tool_result(id, output))
};
```